**The `system` field in Message Batches `params`**

`system` is the field that carries a system prompt in a Message Batches API request. It goes inside that request's `params` object, at the same level as `model`, `max_tokens` and `messages`. A value such as `"You are a helpful science teacher."` is written as a string. The Python request object below is ready for the `requests` list of `client.beta.messages.batches.create`, which is in the SDK's `beta` namespace.

```python
request = {
    "custom_id": "system-prompt",
    "params": {
        "model": "claude-sonnet-5-5",
        "max_tokens": 1024,
        "system": "You are a helpful science teacher.",
        "messages": [{"role": "user", "content": "Explain gravity to a 5-year-old."}],
    },
}
```